A technology specialist supporting teachers gets a question: if the Word files for a leveled lesson fail to build, will Claude just paste the worksheets into the chat and act as though nothing went wrong?

The `k12-lesson-differentiation` skill, in Anthropic's `anthropics/k12-teacher-skills` repository, handles two cases on its Word path. In the first, the render script errors:

```bash
bash scripts/render_all.sh differentiation.json "$OUTPUT_DIR"
```

Claude is told to fix `differentiation.json`, the file the documents are rendered from, and rerun the command. According to the skill, the cause is almost always malformed JSON.

In the second case, file generation fails entirely. The skill then tells Claude to say so clearly, with this instruction: "do not silently fall back to a chat-only delivery." The teacher is supposed to be told plainly that the Word documents were not produced.